The three `putAdditional...` methods of the Anthropic Java SDK set request parameters that the documented Claude API does not cover. `putAdditionalHeader` adds a header, `putAdditionalQueryParam` adds a query parameter, and `putAdditionalBodyProperty` adds a property to the request body. They exist because the SDK's types are designed for convenient use of the documented API, while the SDK still supports working with parts of the API that are undocumented or not yet supported.